A fourth-grade teacher learns that her principal is considering a school-wide AI rollout. She wonders whether the version managed by the school would still help with teaching and relate to her state's standards. The principal, meanwhile, asks whether he could manage the launch.

Anthropic's announcement of Claude for Teachers for US K-12 schools and districts addresses both of them. Under this Enterprise offering, teachers get the same teaching skills and the same connection to academic standards in all 50 states, which covers the teacher's state whichever one it is. For the principal, Anthropic says that administrators "get the controls they need to roll it out." The offering includes single sign-on, role-based access control and domain capture, and it is free for qualifying organizations.